Moving a project from Claude's Messages API to Managed Agents changes how its Agent Skills (packaged instructions and resources) get connected. A Managed Agents session can load skills from a mounted GitHub repository, or the skills can be attached to the agent through an array named `skills`. The Messages API takes a different route: the request includes the code execution tool and names each Skill in `container.skills`.